A technical writer uses Claude Desktop's Code tab mostly for small jobs, such as fixing links and renaming files on her laptop. She'd like Claude to spend fewer tokens reasoning about chores this simple.

Extended thinking is enabled by default. It improves performance on complex reasoning tasks but uses additional tokens. To turn it off, she sets `MAX_THINKING_TOKENS` to `0` in one of two places: a saved local environment (an environment selector entry she starts sessions from) or the local environment editor (opened from the gear icon on her computer's entry, when available).

```text
MAX_THINKING_TOKENS=0
```

Thinking then turns off on the Anthropic API for models that allow it. With a saved environment, only sessions started from it get the variable. On Opus 5, she must also select effort `high` or lower before starting the session.